**`ant auth status` credential labels in version 2.0.0**

`ant auth status`, a command of the Claude API CLI, names credentials by their environment variable alone in version 2.0.0: `ANTHROPIC_API_KEY` and `ANTHROPIC_AUTH_TOKEN`. Earlier releases put the flag name in front, printing `--api-key / ANTHROPIC_API_KEY` and `--auth-token / ANTHROPIC_AUTH_TOKEN`. The same shorter labels appear in the prompt that `ant apply` shows on its first run and in the note about multiple authentication sources.